Two configuration values cause Claude Code 2.1.282 to disregard the sandbox command exclusions that project and local settings contribute:

```
allowUnsandboxedCommands: false
allowManagedDomainsOnly: true
```

The first has this effect when it comes from managed settings or from `--settings`, and the second when managed settings supply it. Either one is enough. The setting whose project and local entries are then ignored is `sandbox.excludedCommands`.